# How to stop Claude Desktop from updating itself in Claude for Government

By default, Claude Desktop on macOS and Windows downloads and installs its own updates. An agency that distributes new versions itself has to switch this off in two places.

1. **Config page.** Ask a tenant administrator to turn on **Block automatic updates** on the Claude for Government Config page and to lock it. The lock keeps every level below the tenant from re-enabling updates. An organization owner can turn the setting on for their own organization but cannot lock it.
2. **Device profile.** Put `disableAutoUpdates` beside `bootstrapUrl` in the configuration profile of each device that should stop updating. In a macOS profile the value is a string:

```xml
<key>disableAutoUpdates</key>
<string>true</string>
```

3. **Restart the app.** The change applies after a restart.

The two controls cover different starts. When Claude Desktop starts with a user signed in and can reach Claude for Government, it obeys the Config page setting. At any other start, for example after a sign-out, it obeys the profile key. Versions earlier than 1.25927.0 differ: the Config page setting alone does not reliably stop updates there, and the app obeys the key at every start, so updates stay off for signed-in users too until the key is removed.

To bring automatic updates back, undo both steps.

**Linux.** The app neither downloads nor installs its own updates. With the standard installer apt installs them, and with the offline installer the agency delivers each version. Neither control changes that. Using both, with the key in `/etc/claude-desktop/managed-settings.json`, stops the app's own check of Anthropic's update hosts for a new version.